**A colleague told me the GoDaddy plugin for Claude has tools for stock levels and also for archiving items in a store. Is she right, and what are they called?**

She is right on both counts. The GoDaddy plugin has two inventory tools, `adjust_store_inventory` and `commit_store_inventory`. It also has four archiving tools: `archive_store_collection`, `archive_store_product`, `archive_store_variant` and `archive_store_variants`. By their names, archiving applies to collections, products and variants, and the variant tool comes in a singular and a plural form.